**Q:** I'm new to Zoom RTMS. How does it number the kinds of media a stream can carry, like audio or chat?

**A:** It uses an enum called `MEDIA_DATA_TYPE`, in which every value is a single bit. The RTMS data types reference in the `rtms` skill of the Zoom plugin (`partner-built/zoom-plugin` in the anthropics/knowledge-work-plugins repository) defines six flags:

| Name | Value | Constant |
|---|---|---|
| `AUDIO` | 1 | `0x01` |
| `VIDEO` | 2 | `0x01 << 1` |
| `DESKSHARE` | 4 | `0x01 << 2` |
| `TRANSCRIPT` | 8 | `0x01 << 3` |
| `CHAT` | 16 | `0x01 << 4` |
| `ALL` | 32 | `0x01 << 5` |

`DESKSHARE` is the name RTMS gives to screen share. Each constant shifts `0x01` one place further left, so the values double from 1 up to 32.